Four Opus versions (5.6, 5.5, 5 and 4.8), three Fable versions (5.2, 5.1 and 5), two Mythos versions (5.2 and 5.1), two Sonnet versions (5.6 and 5.5) and Claude Haiku 5.5 add up to twelve Claude models. This is the set that can accept a new system instruction partway through a Messages API conversation on Amazon Bedrock (bedrock-runtime). The capability is named mid-conversation system messages, and on this platform it requires InvokeModel, since Converse does not support it.